**How to plan another year on Claude Sonnet 5.5**

A team that already calls Claude Sonnet 5.5 through the Claude API can check cost, naming and lifespan in three steps.

**Step 1: Confirm the rates.** Claude Sonnet 5.5 costs $2 per million input tokens and $10 per million output tokens. Batch API requests get a 50% discount on input and output, and a cache read on this model costs $0.10 per million tokens. Cache read prices differ by model, so the figure should not be reused for another model. For the complete price list, with batch discounts and prompt caching rates included, open the Pricing page at https://platform.claude.com/docs/en/about-claude/pricing.

**Step 2: Review the model string in your configuration.** The Claude API identifier is `claude-sonnet-5-5`, while Amazon Bedrock uses `anthropic.claude-sonnet-5-5`. To understand how model IDs, aliases and pinned snapshots work, read "Model IDs and versioning" at https://platform.claude.com/docs/en/about-claude/models/model-ids-and-versions.

**Step 3: Check the retirement commitment.** Claude Sonnet 5.5 is Active (legacy), and it will be retired no sooner than September 28, 2027. If your application also calls other Claude models, one page covers all of them: "Model deprecations", at https://platform.claude.com/docs/en/about-claude/model-deprecations, gives each Claude model's lifecycle status and retirement commitments.

With those three answers recorded, compare against Claude Sonnet 5.6, the current Sonnet model and the suggested migration target. Its base price is the same $2 for input and $10 for output per million tokens.